**Q: What is the "honesty line" in the grant-rfp-writer skill, and why is it so strict?**

The honesty line is a rule in grant-rfp-writer, a skill in Anthropic's Small Business plugin. It tells Claude never to fabricate past performance, staff credentials, program outcomes, financials, or partnerships in a grant or RFP response.

The skill's drafting reference says that on a federal application this is not a style problem. The certification page states that the submission is true and complete, and false statements carry consequences under the False Claims Act. The reference calls this a legal exposure the organization cannot afford and notes that one invented sentence creates it.